API versioning applies to the whole Claude API: each request uses an API version, and there is no such thing as an unversioned call. Requests from the Anthropic Rust SDK (beta) are included. A call such as the following uses an API version even though none appears in the line of code:

```rust
let message = client.messages().create(params).await?;
```

The SDK supplies it, and this version of the SDK sends `2026-10-21`.